**Test setup** checks for an Enterprise Frontier Safeguards (beta) bucket on Amazon S3 run once more the first time you select the bucket for a workspace and save. The Claude Console lists failed checks in a dialog. A refusal can mean that a bucket setting, the bucket's KMS key, an IAM role or an AWS organization policy changed since the test passed. It can also mean another Anthropic organization has used part of this setup or, if your roles have fixed names such as `anthropic-efs-ingest`, this AWS account.